**Replaying what was said in an old session**

A support engineer named Tomás gets a ticket saying that the agent gave a strange answer last week. His team's tool runs on the Claude Agent SDK for TypeScript, and so far he has opened raw files on disk and scrolled through them to find the exchange.

`getSessionMessages()` does this job from code. Version 0.2.59 of the SDK added it to read a session's conversation history from its transcript file. It supports pagination through `limit` and `offset` options, so Tomás can fetch one slice of a long conversation at a time.

Two later releases matter to him. Version 0.2.69 improved the function's memory usage for large sessions with compacted history. Version 0.2.89 added an `includeSystemMessages` option, which optionally includes system messages in the returned history.